**Q: Once StockPilot decides a product needs restocking, how does it work out how many units to buy?**

The reorder-policy skill in Anthropic's StockPilot workshop (`anthropics/cwc-workshops`) targets 30 days of cover plus safety stock, minus what is already on hand:

```
safety_stock = 1.5 × avg_daily_sales × lead_time_days
order_qty    = (avg_daily_sales × 30) + safety_stock − on_hand
```

The result is rounded up to a multiple of the supplier's `min_order_qty`. In the skill's worked example, SKU-0057 has `on_hand = 38`, `avg_daily_sales = 18.2`, `lead_time_days = 7` and `min_order_qty = 50`. Safety stock is 1.5 × 18.2 × 7 = 191.1. The order quantity is 546 + 191.1 − 38 = 699.1, which rounds up to 700.